# Glossary: terms in the optional parts of Sign in with Claude

Sign in with Claude lets users log in to your application with their Claude account through `auth.claude.com`. It is a Beta Service, so endpoints, parameters, and behavior can change, and it might not be suitable for production use.

**Pushed authorization request (PAR).** One of two ways to start a sign-in. The other way places the values in the authorization URL that the browser opens. With PAR, your back end delivers them to `auth.claude.com` directly, which is the right choice when you want them kept out of the browser.

**`request_uri`.** The short-lived handle that PAR returns. It arrives in an HTTP 201 response, has the shape `urn:ietf:params:oauth:request_uri:EXAMPLE`, and is good for 600 seconds (`"expires_in": 600`). Apart from your client ID, it is all that the browser carries.

**Code verifier and code challenge.** The PKCE pair. In Python, the verifier comes from `secrets.token_urlsafe(64)`. The pushed request contains only the challenge, which authlib's `create_s256_code_challenge(code_verifier)` derives, along with `"code_challenge_method": "S256"`. The back end holds the verifier until the code exchange.

**`state` and `nonce`.** Two random values, each made in Python with `secrets.token_urlsafe(32)`. After a pushed request, the back end's stored copies of these and of the verifier feed Step 2 (checking the callback's `state` and `iss`), Step 3 (exchanging the code), and Step 4 (validating the ID token).

**Refresh.** A way for your app to obtain a new ID token while the user stays away from Claude. It uses a refresh token.

**Sign-in connection.** The thing that a refresh token belongs to. Either side can end it: you as the app's developer, or the user.